A lactation consulting app's engineer has a signed-off PDF of Anthropic's health-data contract that a friend forwarded months ago. He intends to click accept himself and route patient chats to the Claude API a minute later.

Several parts of that plan need fixing. The contract is the standard Business Associate Agreement (BAA), and it must be accepted by an authorized legal representative of the organization. In the Claude Console, that person downloads the BAA and the HIPAA Implementation Guide, then accepts. Each step becomes available only after the prior document is downloaded. Enablement is bound to the exact BAA version downloaded there, so that is the copy to review.

Timing matters as well: HIPAA readiness controls can take up to an hour to apply after acceptance, so patient traffic should wait. The configuration is permanent, and an administrator can't disable it.